**A 403 response when archiving a Workspace through the Claude API**

HTTP status 403 is one possible answer to `POST /v1/organizations/workspaces/{workspace_id}/archive`, the Claude API's Archive Workspace endpoint. Because any method can also return general HTTP errors, check `error.details.error_code` in the response body to see whether an endpoint-specific code is present. The specific code that Archive Workspace pairs with status 403 is `sandbox_egress_restricted`.